**Briefing in Questions: Community Rules for anthropics/claude-for-financial-advisors**

*What document is this?*
It is CODE_OF_CONDUCT.md in the Anthropic GitHub repository for Claude for Financial Advisors, a plugin of advisor workflows for Claude Cowork. The file says it was adapted from version 2.1 of the Contributor Covenant.

*Whom does it aim to protect?*
Everyone who participates. The project commits to a welcoming and respectful environment without regard to age, body size, disability, ethnicity, gender identity and expression, level of experience, nationality, personal appearance, race, religion, or sexual identity and orientation.

*Where does it apply?*
In every project space, including issues, pull requests, discussions and any other associated communication channel. Its reach also extends to an individual representing the project in public spaces.

*How does someone raise a concern?*
A person who experiences or witnesses unacceptable behavior can contact a project maintainer directly through GitHub. If the matter does not need to stay private, opening an issue is also an option. Either way, the report is reviewed and handled as confidentially as that channel permits.

*What can happen to a violator?*
The project maintainers determine the outcome, which may be a warning, a temporary ban, or permanent removal from participation.

*Are maintainers exempt?*
No. Maintainers who do not follow the Code of Conduct, or who do not enforce it, may face the same consequences as other participants.